For a small business searching federal contracts, set-aside filters are worth the most, according to the grant-rfp-writer skill in Anthropic's Small Business plugin. Set-aside type is one of five search dimensions the skill's opportunity-sources reference lists, alongside posting date, place of performance, agency and NAICS. All five apply to SAM.gov, which the reference identifies as the central system for federal contract opportunities.